The Spend Limits API for Claude Enterprise sits in the beta namespace of each SDK, with a spelling specific to each language:

- Python: `client.beta.organization.spend_limits`
- TypeScript: `client.beta.organization.spendLimits`
- C# and Go: `client.Beta.Organization.SpendLimits`
- Java: `client.beta().organization().spendLimits()`
- PHP: `$client->beta->organization->spendLimits`
- Rust: `client.beta().organization().spend_limits()`

On the command line, the `ant` CLI groups the same endpoints under `ant beta:organization:spend-limits`.